The `auto` form of `evaluation` on a Claude Managed Agents tool-use event adds the server's determination to the policy name, as a nested `evaluated_permission` object. Its `type` always equals the event's top-level `evaluated_permission` string. For `ask` and `deny` outcomes, the nested object also has a `reason_code`. Here are the `evaluation` values for a call that paused and for a call that the server found safe and ran:

```json
{"type": "auto", "evaluated_permission": {"type": "ask", "reason_code": "indeterminate"}}
{"type": "auto", "evaluated_permission": {"type": "allow"}}
```